# Decision guide: session, memory store or Dreaming?

Anthropic's "Agents that remember" workshop (Code with Claude 2026) offers a rule for choosing among three Claude Managed Agents primitives. It orders them from "cheap, live" at one end to "batch, distilled" at the other.

| Primitive | What it is | Position |
|---|---|---|
| Session | An isolated context where nothing persists | Cheap, live end |
| Memory store | A persistent filesystem that the agent reads and writes across sessions | Middle |
| Dreaming | A job that reads transcripts and writes a new store for consolidated recall | Batch, distilled end |

**Does the agent need to carry state across sessions right now?** The workshop's advice is to reach for a memory store.

**Should the agent reorganize its memory store to make it more effective?** Reach for Dreaming.

**Are there additional transcripts that the agent should remember from?** This is also a case for Dreaming.

**Can a running session switch to a dream's output?** It cannot. Stores attach at session-create time, so the output takes effect when the next session is created pointing at the new store instead of the old one.

To apply the rule to your own domain, the workshop sets a take-home exercise: create a memory store, attach it to your Claude Managed Agent, and run Dreaming over your last week of sessions. Its own setup requires an organization opted into the research preview. It lists two documentation pages:

- Memory stores: https://platform.claude.com/docs/en/managed-agents/memory
- Dreaming: https://platform.claude.com/docs/en/managed-agents/dreaming